**Is there a checklist for validating Enterprise Managed Auth token requests, and which error do I return on failure?**

There are ten checks. Enterprise Managed Auth (Claude Team and Enterprise plans) has Claude trade a signed JWT, the identity assertion, for an access token at your connector's authorization server. After finding the workspace the assertion is for, run these in order on every token request:

1. Issuer
2. Keys
3. Signature
4. Type
5. Audience
6. Client
7. Subject
8. Time
9. Replay
10. Resource

The order matters; for example, the issuer has to be confirmed before any keys are fetched. When the request's `resource` parameter fails, reject it with `invalid_target`. Any other failed check gets `invalid_grant`.